A property-maintenance app triages tenant repair requests for building managers. It skips Anthropic's SDK clients and calls Claude on Amazon Bedrock (`bedrock-runtime`) directly, using `InvokeModel` for classification and `Converse` for chat. A developer wrote one helper that drops the manager's ID in the same spot for both calls.

The helper needs two branches. The ID is a user profile ID, which attributes a request to an end customer, and the two operations carry it in different parts of the body.

With `InvokeModel`, this field sits at the top level of the body:

```json
"user_profile_id": "uprof_011CZkZCu8hGbp5mYRQgUmz9"
```

With `Converse`, it goes in the body's `additionalModelRequestFields` object:

```json
"additionalModelRequestFields": {
  "user_profile_id": "uprof_011CZkZCu8hGbp5mYRQgUmz9"
}
```

Both operations support user profiles, including when streaming. The helper should omit the ID for Claude Opus 4.1, where a request carrying it can fail with a `400`.